**Channel service getters in the Zoom Contact Center SDK for Android**

`getZoomCCChatService()`, `getZoomCCVideoService()`, `getZoomCCZVAService()` and `getZoomCCScheduledCallbackService()` are the four channel services of the Zoom Contact Center SDK for Android, as listed by the `contact-center/android` skill in the partner-built Zoom plugin (anthropics/knowledge-work-plugins). Each one corresponds to a channel that a native Android app can integrate:

```
getZoomCCChatService()               // chat
getZoomCCVideoService()              // video
getZoomCCZVAService()                // ZVA
getZoomCCScheduledCallbackService()  // scheduled callback
```